**Q: I assumed MCP server prompts were fixed blocks of text. Is there any way for the client to pass in a value, such as which document to work on?**

Prompts in a Python MCP server can take parameters. Declare each one as an argument of the function decorated with `@mcp.prompt()`, and describe it with `Field(description=...)`. Inside the function, an f-string places the value into the prompt text.

```python
@mcp.prompt(
    name="format",
    description="Rewrites the contents of the document in Markdown format."
)
def format_document(
    doc_id: str = Field(description="Id of the document to format")
) -> list[base.Message]:
    prompt = f"The id of the document you need to reformat is: {doc_id}"
    return [base.UserMessage(prompt)]
```

Here `doc_id` is a string parameter, and `base` is imported with `from mcp.server.fastmcp.prompts import base`.